Claude Haiku 4.5, a legacy model that remains available, is offered on seven platforms:

1. Claude API
2. Amazon Bedrock
3. Amazon Bedrock (bedrock-runtime)
4. Claude Models on Google Cloud (Google managed)
5. Microsoft Foundry
6. Claude Platform on AWS
7. Claude Models on Google Cloud (Anthropic managed)

The model ID is not the same on all seven, so the identifier has to match the platform that receives the request.